# Design note: what administrators can see and explain after Claude Code 2.1.326 and 2.1.327

**Context.** An organization manages Claude Code across many machines. Two releases, 2.1.326 (November 16, 2026) and 2.1.327 (November 17, 2026), made central choices easier to trace.

**Host identity in telemetry.** OpenTelemetry resource attributes describe where telemetry comes from. Version 2.1.326 added `OTEL_RESOURCE_INCLUDE_HOST`, which puts `host.name` and `host.id` among those attributes. It is off by default, so an administrator who wants to tell machines apart by these attributes has to turn it on.

**Rolling out `managed-mcp.json`.** When an administrator adds this file while people are working, their MCP servers can stop loading. Version 2.1.326 added a message in the session that explains the cause. The rollout plan should still ask users to restart open sessions, because a file added mid-session may apply at the next check and applies in full only after a restart.

**Features turned off by the environment.** A provider, or an environment variable such as `DISABLE_TELEMETRY`, can turn features off. Since 2.1.326, `/status` has a row that reports this, which makes it the first thing for support staff to request when a user says that a feature is unavailable.

**Two sets of credentials.** A machine can have both an API key and an Anthropic profile set, and Claude Code warns about that. Version 2.1.327 improved the warning: it names the one in use and tells the user how to switch to the profile.